Prompt edits to a car parts seller's shopping assistant get merged after a quick look, and the team learns about regressions from customer complaints. The developer wants automated checks that use the company's real products and run in the CI pipeline.

The `/author-commerce-evals` command does this. It belongs to the Claude Code plugin shipped with Claude for commerce, an open-source blueprint for shopping and merchant agents. Running it builds an eval suite with three parts: a runner, a first set of cases written against the seller's own catalog, and a replay gate for CI.

```
/author-commerce-evals
```

The cases therefore concern the seller's brake pads and filters, not the fictional data in the blueprint's examples. It differs from `/add-commerce-flow`, which writes first eval cases only for the one flow it adds. Plugin installation steps are in the Claude for commerce repository README.